An integration engineer at a logistics company posts a chat message whenever the parent organization's Centralized Management setup changes. Every message says only "setup changed", and the team wants to know what actually happened.

The events come from the Claude Compliance API (`GET /v1/compliance/activities`) as `parent_organization_centralized_management_setup_updated` activities. Their `action` field says how the setup changed, and it is one of ten values: `abandoned`, `child_joined`, `completed`, `force_approved`, `nominee_added`, `nominee_removed`, `nominee_role_changed`, `restarted`, `started` or `unspecified`.

The engineer writes one message per value. The three values that begin with `nominee_` concern the proposed administrators: one was added, one was removed, or one's role changed. `force_approved` corresponds to the setup's remaining organizations being force approved. The handler needs a branch for `unspecified` too, because it is one of the possible values.